Ravi built a warehouse assistant in TypeScript in mid-2024. It lets Claude on Amazon Bedrock call his stock-lookup functions, and he wrote all the surrounding plumbing himself. Before refactoring, he wants to know what the SDK has gained since then.

The feature he already uses is tools, which Anthropic's TypeScript Bedrock SDK, `@anthropic-ai/bedrock-sdk`, began supporting in version 0.10.0 (2024-05-30). Two later releases built on that:

- Version 0.25.0 (2025-09-17) added support for `toolRunner` helpers on the client.
- Version 0.31.0 (2026-06-18) changed streaming to parse partial tool JSON input lazily.

Ravi should upgrade to 0.25.0 or later to evaluate the `toolRunner` helpers against his own plumbing. Because his assistant streams its responses, going to 0.31.0 or later also brings the lazy parsing of tool input that has only partly arrived.